Leo changed a value in his home-folder configuration, reran his Python agent inside a client's repository, and saw no difference. The same setting, it turns out, also appears in two files inside the repository, and he needs to know which copy wins.

When the Python Agent SDK loads more than one settings file, most settings follow this precedence, from highest to lowest:

1. Local settings in `.claude/settings.local.json`
2. Project settings in `.claude/settings.json`
3. User settings in `~/.claude/settings.json`

Leo edited the user file, which ranks last, so the repository's values overrode his. For most settings, putting his value in `.claude/settings.local.json` makes it win over the other two files without touching the version-controlled project file. The order covers most settings rather than all of them, and it applies only to the files actually loaded, which the `setting_sources` option of `ClaudeAgentOptions` controls.